**Q: I have a `loop.md` in my home folder and my repo has one as well. Which does Claude Code use for `/loop`?**

The repo's file wins. `loop.md` is the file that sets the default prompt for bare `/loop`, and Claude looks for it in two places, using the first one it finds:

| Path | Scope |
| :- | :- |
| `.claude/loop.md` | Project-level; takes precedence when both files exist |
| `~/.claude/loop.md` | User-level; applies in any project that does not define its own |

Your home-folder version therefore serves as the default only in projects that lack `.claude/loop.md`. If the file is missing from both locations, the loop falls back to Claude Code's built-in maintenance prompt, which handles unfinished work, the branch's pull request and cleanup passes.